A school district's finance office has a style sheet that every budget summary must follow. Its developer currently pastes the sheet into the first message of each run and wants the agent to find it waiting instead.

Claude Managed Agents supports this by seeding a memory store (beta), a set of text documents that persists across sessions. Seeding is optional and pre-loads reference material before any agent runs. In the Python SDK, the call takes the store ID, a `path` and the `content`:

```python
store = client.beta.memory_stores.create(
    name="Finance Style",
    description="Formatting rules for budget summaries.",
)
client.beta.memory_stores.memories.create(
    store.id,
    path="/formatting_standards.md",
    content="All reports use GAAP formatting. Dates are ISO-8601...",
)
```

Each document, called a memory, is capped at 100 kB (about 25k tokens), so a style sheet larger than that has to be split across several paths.